**Which request parameters can change between turns?**

*Can I vary effort, `max_tokens` or `tool_choice` per turn without breaking replayed thinking on the Claude API?*

Yes. The preserved-thinking prefix check tests whether the conversation before a replayed `thinking` block is unchanged, and today none of these settings belongs to the prefix it compares:

- `max_tokens`
- `temperature` and other sampling parameters
- `tool_choice`
- `metadata`
- `stop_sequences`
- `stream`
- `service_tier`
- `output_config`, including effort
- the `thinking` configuration itself

An agent can therefore raise effort for a hard turn, change `tool_choice` on the next one, and switch streaming on or off without failing the check. This describes current behavior.